**Q: Our Windows build machines already run a third-party SSH server. Can we keep it for Claude Desktop SSH remote sessions, or does the choice matter?**

The choice matters: use Microsoft's OpenSSH Server on Windows hosts. In an SSH remote session, Claude Desktop runs the Claude Code engine on the host, and with other SSH servers on Windows, that engine doesn't survive a dropped connection. If a user's network cuts out while connected through your third-party server, the engine on the build machine doesn't keep running.

While you're switching, confirm the other Windows basics. The host must be Windows on x64 or arm64, have PowerShell as its shell, and have `git` on the path for git features.